**Stable rules first, changing reference text second: ordering a cached Claude system prompt**

Instructions for an assistant seldom change, whereas its knowledge base documents get refreshed. Putting the instructions in one block and the documents in a later block lets a refresh happen without invalidating cached tools or instructions. Each block gets its own prompt caching breakpoint, as in this Python SDK call:

```python
response = client.messages.create(
    model="claude-opus-5-6",
    max_tokens=1024,
    system=[
        {"type": "text", "text": instructions, "cache_control": {"type": "ephemeral"}},
        {"type": "text", "text": documents, "cache_control": {"type": "ephemeral"}},
    ],
    messages=[{"role": "user", "content": "Can you search for information about Mars rovers?"}],
)
```

Refreshing mid-conversation can cause a 400 error on models with preserved thinking if thinking blocks are returned. The mechanism is a list-valued `system` with `cache_control` on both blocks.